**`data-consolidate` and systems of record**

The `data-consolidate` skill in Anthropic's Claude for Manufacturing plugin writes nothing back to any system of record. Its job is to read a plant's scheduled exports and connector data, join them, and hand back files. Step 8 of its workflow, "Emit," produces two outputs: the consolidated dataset, a queryable workbook, and the data quality report, an HTML page that explains the mismatches found.